**Skipping the connector prompt on later tasks**

To stop Claude from asking about your personal connectors whenever you @-mention it in Slack, save your answer. The saved answer, either **Allow** or **Allow with review**, carries across all channels, and Claude Tag then begins those tasks with no prompt. You save it by ticking a box on the prompt before you click your choice; the box is labeled **Use this choice for future requests**.